**Same Compliance API call, two projects, two different 409 messages. Why?**

`DELETE /v1/compliance/apps/projects/{project_id}` words its 409 Conflict according to the kind of project. A classic project, one whose `is_coordinated` is `false`, returns this while chats are still attached:

```text
The "claude_proj_01KGp4eZNug9ri4kE35RSppq" project cannot be deleted as it has chats attached to it. Delete or detach all chats, and try deleting the project again.
```

A project in the new projects experience returns this instead:

```text
The "chan_01Hq7ZkXw3Tn5vB8mRc2LdPy" project was not deleted as it has sessions attached to it that this API cannot delete.
```

Both have type `invalid_request_error`. The first clears once the chats are deleted or detached. The second points to a session the endpoint cannot delete, a chat connected to the owner's computer, or more than 5,000 sessions, and it repeats until that cause is removed.